Ctrl-C used to end things tidily when a developer prototyped her seed-catalog translation agent with a command-line runner. After she rewrote the runner as her own standalone program, stopping it mid-job left files behind.

The two kinds of self-hosted worker in Claude Managed Agents (beta) treat SIGTERM and SIGINT differently. The `ant` CLI needs no setup, because it handles both signals itself: it cancels any in-flight tool call, posts that call's error result, and marks the work item `stopped`. The SDK's `EnvironmentWorker` installs no signal handlers at all.

An SDK worker that runs as its own process therefore needs a handler in your code for both signals, and that handler must cancel the worker. A canceled worker shuts down its running session before it exits, whereas a killed process runs no teardown.